Testing a trading idea on real Hyperliquid history, with fees and slippage counted, can start from a description given to Claude. Claude assembles the described strategy out of strategy components, runs the backtest over that history, and explains what came out. The components belong to Keel, a Claude marketplace plugin for Hyperliquid crypto perpetual futures, and its listing describes this workflow for users who have connected Keel to Claude.